An incoming inquiry to a small business can call for one of four responses: getting it to a human immediately, replying and booking it, replying with a single question, or replying honestly and referring the person elsewhere. Those actions correspond to the labels Hot, Qualified, Unclear and Out of scope. This four-bucket scheme is how Claude is told to sort leads in the speed-to-lead skill of Anthropic's Small Business plugin.